**Q: Our identity provider's ID tokens are bare, with no email and no groups. Can the Claude apps gateway get those somewhere else, and might that overwrite what's in the token?**

Turn on `userinfo_fallback` in the `oidc` block of `gateway.yaml`. It defaults to `false`. Once enabled, the Claude apps gateway fetches email or groups from the provider's `/userinfo` endpoint whenever the id_token omits them.

```yaml
oidc:
  userinfo_fallback: true
```

Nothing gets overwritten. The id_token stays authoritative, and userinfo only fills gaps, so a value already in the token is the one the gateway uses. The setting is needed for Keycloak lightweight access tokens, the Okta org server, and ADFS minimal tokens.